**`"drop_block"`, thinking removal, and context editing compared**

`"drop_block"` is a value to send to the Claude API when application code has summarized or cut older turns on a model with preserved thinking, such as Claude Opus 5.6. Such a cut changes the history before the kept turns, so their thinking is no longer valid. Removing those thinking blocks in code is the alternative to `"drop_block"`. Every further cut invalidates the kept turns' thinking again, so cuts should be infrequent and large. Context editing covers a different need: clearing old tool results.